Seedance 2.0 R2V (reference-to-video) is the default model for UGC, promo and talking-avatar video in the QuickDesign CLI skill, which teaches Claude to generate media with the `quickdesign` command. The skill gives other models their own roles. Nano Banana 2 is the default for image edits and for composing products from several reference images. Kling 3 Pro serves as the budget alternative for loops and non-spoken b-roll. Seedance 2.0 I2V (image-to-video) is treated as niche and is used only when the user explicitly opts in.